Claude does not have the context a developer holds about a use case, and unclear instructions might keep it from making the intended inferences. A developer trimming a prompt that sorts bug reports can delete repeated rules and irrelevant background, but should keep the sentence explaining what each category means. Cutting redundancy while preserving intent is the Claude API latency tip known as being clear but concise.